Roots (`roots/list`, `notifications/roots/list_changed`) is a Model Context Protocol (MCP) feature that gives informational guidance about which directories or files a server should operate on. SEP-2577, the proposal created 2026-04-14 that deprecated it, noted that Roots exposes information about the client's filesystem to servers. The proposal concluded that removing Roots reduces the risk of servers using root information to attempt directory traversal or to access files outside intended boundaries.